**Before I debug any application code, is there a way to sanity-check the AWS side of a Claude Platform on AWS setup from the terminal?**

Two AWS CLI commands cover it. The first verifies outbound web identity federation, the account-level setting that Claude Platform on AWS requires, and it retrieves your account's issuer URL:

```bash
aws iam get-outbound-web-identity-federation-info
```

The second confirms that your AWS credentials are working. These are the credentials used for Signature Version 4 (SigV4) request signing:

```bash
aws sts get-caller-identity
```

The commands answer different questions. One looks at a setting on the AWS account, and the other looks at the credentials configured where you run it, so run both.